Custom logging in the Anthropic TypeScript SDK (`@anthropic-ai/sdk`) is turned on by giving the client a `logger`. Without one, the library writes its log messages to `globalThis.console`. Most logging libraries are supported, among them pino, winston, bunyan, consola, signale and @std/log. If a particular logger fails to work with the SDK, open an issue.

```typescript
import pino from "pino";

const logger = pino({ level: "debug" });

const client = new Anthropic({
  logger: logger.child({ name: "Anthropic" }),
  logLevel: "debug"
});
```